The QuickDesign UGC video pipeline holds one voice across a multi-segment talking-avatar video with an `audio_urls` reference. Segment 1's audio is extracted and passed as `--reference-audio` to Segments 2..N, so Seedance 2.0 reference-to-video natively matches the voice character in every segment. According to the pipeline document, validation showed the measure it calls ZCR staying within about 0.001 of the Segment 1 baseline. The audio is extracted with:

```bash
quickdesign video extract-audio <seg1.mp4> -o <seg1-audio.mp3>
```